**Q: Our convention is to prefix Helm release names with the team name. The setup ServiceAccount for MCP tunnels is always `mcp-tunnel-setup` regardless, right?**

Don't count on it. In the Anthropic Helm chart for MCP tunnels (research preview on Claude Platform), the setup component has its own ServiceAccount in the release namespace, and the name comes from Helm's `fullname` convention. With the release name `mcp-tunnel`, that gives `mcp-tunnel-setup`. With any other release name, render the chart and read the real name:

```bash
helm template <release> ... | grep -A2 'kind: ServiceAccount'
```

Do this before you create the Workload Identity Federation rule, because the rule's subject contains the ServiceAccount name.